The Sequence connector for Claude has a revenue reporting feature, labelled "Report on revenue" in its Claude marketplace listing. Through it, Claude can pull invoiced revenue from a user's Sequence data to support reporting and analysis. The connector's revenue tools include `getInvoicedRevenue`, `getRevenueJournal`, `listRevenueJournals` and `getRevenueWaterfall`.